To read the system prompt that Claude Opus 4.8 runs with on claude.ai or in the Claude apps, a developer can turn to Anthropic's published copy of it. Anthropic places that text in the release notes of the Claude Platform documentation, on the system prompts overview page. The `#claude-opus-4-8` anchor leads to this model's entry: https://platform.claude.com/docs/en/release-notes/system-prompts/overview#claude-opus-4-8.